Last week a home cook worked out a bread recipe with Claude in a temporary conversation, the kind started with the ghost icon. Today she asks Claude in a regular chat to look through earlier conversations for the flour quantities, and nothing turns up.

This is expected behavior. The ghost icon starts an incognito chat, which isn't saved to chat history, and Claude doesn't pull information from incognito chats when it searches previous conversations. A closed incognito chat can't be reopened either.

For recipes she may want later, a regular chat is the better choice. If she only wants to keep Claude's memory out of it, she can turn off "Memory" in the "+" menu before her first message. That chat stays in history, and Claude can still find it when searching past chats.